**Q: One of our APIs wants Basic auth. Does srt-proxy always inject credentials as Bearer tokens?**

Bearer is the default, with two exceptions. In Anthropic Sandbox Runtime's `srt-proxy`, the decider (the process that approves requests) can attach a credential, naming its class in `cred` and giving the value in `credential`. The proxy normally sends it as `Authorization: Bearer <value>`. A class named in the `--basic-credential-class` flag goes as `Authorization: Basic <value>` instead, and its value is the base64 of `user:password`. That flag covers your API. The second exception is built in: a value of class `github` for `github.com` goes as HTTP Basic with the user `x-access-token`.